Renata is presenting a live coding demo at a meetup. At rehearsal, people in the back row couldn't read her Claude Code conversation in VS Code on the projector, and the typeface looked thin.

Two VS Code settings control the conversational text in the Claude Code extension's chat panel, and both require VS Code 1.104 or later:

- `chat.fontSize` sets the size, in pixels, of the conversation text and the prompt box where she types. Code blocks and tool output scale with it.
- `chat.fontFamily` sets the font of the conversation text and the prompt box.

She finds both by searching VS Code's settings for `chat font`, then raises the size and picks a heavier typeface. These settings also style VS Code's built-in chat, so Renata may want to restore her old values after the talk.